A small team has been asked to rethink how it ships software with AI, but its lead has no authority to skip or change steps owned by other departments. Every experiment feels risky.

Andy Fang, co-founder of DoorDash, explained in an "Office Hours with Boris Cherny" conversation how his company backs such teams. Boris Cherny had asked how Fang staffs a small team that is given space to experiment. Fang said DoorDash tries to make sure these teams feel safe experimenting and pushing.

The method is executive, VP-level sponsorship of the particular workstream. Fang leans in directly himself, or he asks executives from engineering or adjacent functions to lean in with the team. The message is that whatever the team needs to do to get unblocked, it has sponsorship from high-up leadership to do so.